**Questions and Answers: Why CodeRabbit Selected Claude**

CodeRabbit is a code review platform that relies on Claude for analysis and feedback. These answers draw on Anthropic's case study of the company, which does not state which Claude model version CodeRabbit used.

**What problems did the chosen model have to address?**
Development teams juggle multiple specialized tools across languages and frameworks, which fragments their quality assurance. Their security scanning tools, meanwhile, bury them in false positives (alerts that turn out not to be real problems) and still miss context-dependent vulnerabilities.

**Was Claude the only model considered?**
No. CodeRabbit evaluated multiple AI models before choosing Claude.

**Which strengths decided the matter?**
The case study names three. Claude showed superior context management across large repositories. It could translate complex technical concepts into clear explanations. Its security reasoning came with minimal false positives, the same failing that the case study attributes to scanning tools.

**How did CodeRabbit describe Claude's understanding of code?**
"Claude demonstrates an exceptional ability to grasp not just syntax, but underlying architectural patterns and implementation nuances," said Aravind Putrevu, Developer Relations Lead at CodeRabbit.

**Was the integration difficult?**
According to the case study, it was smooth. Anthropic's clear API specifications and modern SDK (software development kit) architecture allowed CodeRabbit to bring in Claude's capabilities rapidly, and the company kept reliable infrastructure and consistent performance at scale while doing so.

**What changed afterward?**
The case study reports that CodeRabbit with Claude delivers code 86% faster, moving delivery from days to hours. It also reports that code review issues are reduced by over 60%.